Lena runs engineering for a debate club platform. Her server already processes live speech from Zoom and works out talking points, but the debaters want to see the results, and press a few buttons, inside the Zoom window itself.

The `zoom-rtms` skill in the partner-built Zoom plugin for Claude describes a common, optional architecture for this. Zoom Realtime Media Streams (RTMS) stays on the backend. The developer adds a Zoom App SDK frontend for in-client UI and controls, then streams the backend's RTMS outputs to that frontend over WebSocket. SSE, gRPC, and queue workers are named as alternatives.

The split follows the job of each part. RTMS handles the media and data plane, while frontend frameworks or Zoom Apps handle presentation and user interactions. Lena would keep her processing server, build the panel with the Zoom App SDK, and push the talking points to it.